**Q: After I call `events/subscribe` on an MCP server, where in the response do I find the signing secret it generated for me?**

There isn't one, because the secret travels the other way. Under SEP-3415, the MCP Events Extension (created 2026-10-05, Final), the client supplies the webhook secret as `delivery.secret` in the subscribe request. It is REQUIRED, and it is per subscription.

Two alternatives have drawbacks that this design avoids. Server-generated per-subscription secrets have a write-back race after subscribe, because the secret only exists once the server has answered and must then be stored on the receiving side. Per-endpoint secrets, where one secret covers a whole callback endpoint, need an out-of-band registration step. With a client-supplied secret per subscription, neither problem arises.